**Decision guide: choosing what to do after Step 4 of the clinical-trial-protocol skill**

Anthropic's clinical-trial-protocol skill, in the anthropics/healthcare GitHub repository, drafts trial protocols for devices or drugs in six steps numbered 0 to 5. After Step 4 completes successfully, the skill tells Claude to pause, show the Protocol Completion Menu exactly as written without improvising other options, and wait for your selection.

**What the menu shows.** It lists the study design, sample size, primary endpoint and study duration, all taken from metadata. It also names the draft file, `waypoints/02_protocol_draft.md`, and gives its size in KB.

**What exists at this point.** Steps 2, 3 and 4 have written markdown waypoints, which are saved files in the `waypoints/` directory: `02_protocol_foundation.md` (sections 1-6), `03_protocol_intervention.md` (sections 7-8), `04_protocol_operations.md` (sections 9-12) and the concatenated `02_protocol_draft.md` from Step 4. You can read and edit these files directly, and the individual section files are preserved to make regeneration easier.

**Your three options:**

1. *Review Protocol in Artifact.* Choose this to read the work now. Claude pauses, lets you open the section files and waits for further instruction.
2. *Concatenate Final Protocol (Step 5).* Choose this when you want the final document. Claude reads and follows `references/05-concatenate-protocol.md`, which joins all section files into the final protocol, delivered as `waypoints/protocol_complete.md`. A final summary follows.
3. *Exit and Review Later.* Choose this to stop for now. Claude displays "✓ Protocol sections saved. You can resume with Step 5 anytime to concatenate." and exits.

Whichever option you pick, the skill describes its output as a preliminary protocol that does not constitute FDA or IRB (institutional review board) approval.